**My scheduled agent sends a daily digest, and sending it twice or not at all would be embarrassing. It's set for 1:30 AM local. Risky?**

Yes, 1:30 AM falls inside the window to avoid. Scheduled deployments in Claude Managed Agents (beta) follow the local wall clock, so daylight saving changes affect them: a time missing on a spring-forward day gets no trigger, and a time repeated on a fall-back day fires twice.

You have two fixes when missed or duplicate executions are unacceptable. One is to use UTC for the schedule. The other is to keep your local timezone and move the job outside 1–3 AM, for example to 4 AM:

```json
{
  "type": "cron",
  "expression": "0 4 * * *",
  "timezone": "America/New_York"
}
```